`selectedModel` is the state variable that controls which Claude model is currently selected in the Claude Customer Support Agent quickstart. It is initialized like this:

```typescript
const [selectedModel, setSelectedModel] = useState("claude-haiku-4-5-20251001");
```

That starting value is the ID of Claude Haiku 4.5, which makes it the default model. To switch models in the UI, the app uses a dropdown component that updates `selectedModel`.